To rehearse a release, the developer of a wedding-seating planner wants the app to use saved staging settings, even though the machine already carries production sign-in variables. Running `ant profile activate staging-profile` changed nothing.

Activating a profile, which is a named configuration file, only makes it the active profile, and that source ranks last in the Anthropic SDK's credential order. It is read from `<config_dir>/active_config`, falling back to a profile named `default`, and loses to the Workload Identity Federation (WIF) variables that exchange an identity provider's JWT for a Claude API token.

Naming the profile in the environment moves it ahead of those variables:

```bash
export ANTHROPIC_PROFILE="staging-profile"
```

The SDK now loads `<config_dir>/configs/staging-profile.json`. If that file is missing, the SDK reports an error and does not try the next source. A constructor argument, `ANTHROPIC_API_KEY` or `ANTHROPIC_AUTH_TOKEN` still outranks the named profile.